# Code review: trimming a `CLAUDE.md` for Claude Code

`CLAUDE.md` holds instructions that Claude reads while working in a repository with Claude Code. This version was submitted for review:

```text
## Layout
src/handlers holds the route handlers. src/middleware holds middleware.

## Rules
IMPORTANT: ALWAYS USE THE SHARED LOGGER.
NEVER READ secrets/prod.key!!!
Don't be lazy. Keep going and loop until done.
```

**Layout block: delete.** Claude reads the repo itself, so a tour of the architecture and directories adds nothing. The file should carry only what the repo doesn't show.

**Logger line: reword plainly.** Older Claude models sometimes needed capitals. Current models follow an ordinary sentence, and stacking emphasis mostly makes Claude apply the rule too broadly. If a line keeps getting lost, shorten the file instead of shouting.

**Secrets line: move it out.** A rule with no exceptions belongs in a deny rule or a hook. Claude Code applies those itself, whereas text in this file is left to the model's judgment.

**"Keep going" line: replace with a check.** Current models usually carry an agreed task through unprompted. A check that must pass is a different thing and still pays off. When a run does halt early, say `continue`; for unwatched runs, `/goal` or a `Stop` hook can send Claude back to work.

**Missing: the install command.** New worktrees (fresh checkouts for parallel sessions) have no dependencies installed, and Claude needs the command to set them up.

Suggested result, with the secrets restriction configured as a deny rule:

```text
Install dependencies in a new checkout with: npm install
Use the shared logger.
A task is done when the test suite passes.
```